**What value should I use to make the Python Agent SDK's buffer-size error go away?**

The `CLIJSONDecodeError` about "maximum buffer size" stops once `max_buffer_size`, the cap on the length of one message from Claude Code, is large enough for your biggest message. Set it in `ClaudeAgentOptions`:

```python
options = ClaudeAgentOptions(max_buffer_size=64 * 1024 * 1024)
```

A value of `64 * 1024 * 1024` covers a screenshot, and it covers reading an entire PDF with the Read tool all the way up to Read's 20 MB limit. It isn't guaranteed to fit everything, though. An Edit of a very large file, for example, can still go past it. Should the error return, pick a higher number.